**Worked example: what Claude's tokens resolve to in a small MCP App**

Consider an MCP App, an interactive interface inside a Claude conversation, that shows a task summary with a "Mark complete" button. Its stylesheet follows the token example from Claude's MCP App design guidelines. A token here is a CSS custom property that the host client supplies.

```css
.my-app {
  background: var(--color-background-primary);
  color: var(--color-text-primary);
  font-size: var(--font-text-md-size);
  line-height: var(--font-text-md-line-height);
}

.card {
  background: var(--color-background-secondary);
  border-color: var(--color-border-primary);
  border-width: var(--border-width-regular);
  border-radius: var(--border-radius-md);
}

.button {
  background: var(--color-background-inverse);
  color: var(--color-text-inverse);
  font-weight: var(--font-weight-semibold);
  border-radius: var(--border-radius-md);
}
```

The container, `.my-app`, gets 16px text with a line height of 1.4. Its background is `#FFFFFF` in light mode and `#30302E` in dark mode, with text in `#141413` and `#FAF9F5` respectively.

For the task summary, `.card` switches to the secondary background, which is `#F5F4ED` in light mode and `#262624` in dark mode. Its border width resolves to 0.5px and its corners to 8px.

On `.button`, the two inverse tokens work as a pair. Light mode produces `#FFFFFF` text on `#141413`, and dark mode produces `#141413` text on `#FAF9F5`. The weight resolves to 600. The button and the card both reference `border-radius-md`, so their corners match.

Suppose the developer also wants a shadow under the card. Adding `box-shadow: var(--shadow-hairline);` to `.card` applies one shadow layer, `0 1px 2px 0 rgba(0, 0, 0, 0.05)`.